"Who won the most recent Miami Grand Prix?" led Claude Haiku 5.5 to request a mock `web_search` tool, since the model had no way to be certain its knowledge was up to date. Two other questions, "Who won the superbowl in 2022?" and "What color is the sky?", got direct text answers from the same setup. In the Claude Cookbook "Tool choice" notebook, the system prompt told Claude to search only when it lacked a confident answer, and the setting that let it choose per question was `tool_choice={"type": "auto"}`.